**Q: Did Anthropic really find that handing its analytics agent all its old SQL barely helped?**

Yes, and its data team called this its most useful ablation (a test varying one component against a fixed eval set). As reported June 3, 2026, the team gave the agent direct grep access to thousands of files of dashboard, transformation and analyst-notebook SQL, and verified in transcripts that it read them before every answer. Accuracy moved by less than a point in either direction. For about 80% of the questions the agent got wrong, the answer was in the corpus, yet its presence didn't predict getting them right. The team concluded that the bottleneck was structure, meaning mapping a question to the right entity, rather than access to prior work. That finding redirected months of roadmap.